**When a Claude Code session has no permission mode configured**

Someone who opens Claude Code interactively in the terminal or in VS Code without having configured a permission mode still needs a mode to begin in. Version 2.1.284 changed which one that is, on all plans and providers alike: such sessions start in auto mode. Users who want a different starting mode can set `permissions.defaultMode`, which continues to take precedence over the auto mode start.